**Q: Is there a single switch that shuts off every Claude Desktop extension for our members, even approved ones?**

On Enterprise plans, yes. The control is called **Block all desktop extensions**, it is in beta, and it requires Claude Desktop 4.29.0 or later. It turns off desktop extensions for your organization's members, including those on your allowlist. The change lands when Claude Desktop next gets the setting: installed extensions stop working and the extension directory is hidden. It covers only accounts in your organization, so a personal account signed in on the same computer is unaffected. One more exception applies to managed machines: if the `isDesktopExtensionEnabled` device key is already set on a computer, that key decides whether extensions work there.